**`.describe()` on MCP tool parameters**

`.describe()` attaches explanatory text to a parameter in an MCP tool's schema, and that text shows up in the schema Claude sees. For this reason the tool-design reference of the `build-mcp-server` skill (in the `mcp-server-dev` plugin) says to describe every parameter. Its example:

```typescript
{
  query: z.string().describe("Keywords to search for. Supports quoted phrases."),
  status: z.enum(["open", "closed", "all"]).default("open")
    .describe("Filter by status. Use 'all' to include closed items."),
  limit: z.number().int().min(1).max(50).default(10)
    .describe("Max results. Hard cap at 50."),
}
```

Optional parameters should likewise carry a hint rather than being left bare.